CMEK attachment carries two limits. In customer-managed encryption keys (CMEK), Anthropic encrypts certain data at rest that Claude stores with a key from the customer's own cloud key service. First, a key that has been attached can be neither removed nor replaced. Second, the key's protection applies only to data written after the key takes effect, so earlier data isn't protected by it.